**When a Managed Agents multiagent session hits its budget, does everything stop at once?**

*I assumed it was a hard kill switch, but my logs show one subagent still working after another had paused.*

Your logs are right. In Claude Managed Agents (beta), the session budget is one cap shared by all threads, where a thread is the separate event stream each agent runs in. As the cap is reached, the threads pause independently, each with `stop_reason: budget_reached`. One thread can already be paused while another finishes the request it has in flight, so expect the pauses to be staggered.

There is also a precedence rule. If a thread is waiting on `requires_action`, that wait outranks the budget cap at the session level. Keep this in mind when you interpret session-level state for a session that has reached its cap.